**Model support added to the Anthropic PHP SDK in September 2026**

The Anthropic PHP SDK added four model identifiers across three releases in September 2026. Version 0.46.0 (2026-09-01) added support for `claude-fable-5-1` and `claude-mythos-5-1`. Version 0.51.0 (2026-09-22) followed with `claude-opus-5-5`, and version 0.52.0 (2026-09-28) added `claude-sonnet-5-5`. Among these, Opus support came six days before Sonnet support.